**`claude-instant-1.0`, `claude-instant-1.1`, `claude-instant-1.2`**

The Claude Instant family had three model IDs: `claude-instant-1.0`, `claude-instant-1.1` and `claude-instant-1.2`. All three share one retirement date, November 6, 2024. Anthropic calls a model retired when it is no longer available for use, so any Claude API request to one of these IDs fails. Through the Messages API on the Claude API, that failure arrives as a 404 `not_found_error`.